Why must `inline_agents` and `predefined_agents` be sent along when a multiagent member of a Claude Managed Agents (beta) agent goes from `disabled` to `enabled`? Such an update replaces the entire member instead of merging into it, so the rule that omitted keys keep their stored values doesn't cover them. The trigger is a member of the `multiagent_20261001` block whose `type` in the `agents.update()` request is different from the `type` that is stored.